Mei, an engineering manager, committed a shared Docker setup to every repository so that her team would run Claude Code the same way. Then she noticed a developer launching Claude Code straight from a laptop terminal, with nothing stopping him.

This is expected. Committing the claude-code repository's example dev container, a Docker container that VS Code or a compatible editor manages, standardizes the environment across a team. It is a convention rather than an enforcement boundary, because Claude Code does not require a container. If developers should not be able to run Claude Code outside the dev container, Mei's organization has to enforce that with its device management or software allowlisting tools. The built-in Bash sandbox is the only approach that Claude Code enforces itself, through managed settings.